**Q: I'm new to this API. How do I narrow skill usage results, and if I add several conditions, are they ANDed or ORed?**

Add `filter[]` parameters to `GET /v1/organizations/analytics/skills`, the Claude API's beta Get Skill Usage endpoint. Each entry has the form `dimension:value`, such as `filter[]=rbac_group_id:{id}`. Repeated entries for the same dimension combine as OR, and entries for different dimensions combine as AND. A request can hold at most 100 entries.

```
GET /v1/organizations/analytics/skills?date=2026-03-02&filter[]=product:claude_code&filter[]=product:cowork&filter[]=rbac_group_id:{id}
```

That request means the product is Claude Code or Cowork, and the RBAC group is the one given. The endpoint is for Claude Enterprise organizations and requires an API key with the `read:analytics` scope.